**Q: Migrating from Claude Sonnet 5.5 means rewording our system prompt. Can open conversations get the new prompt and `claude-sonnet-5-6` together?**

Apply the new prompt to new conversations. When you send thinking blocks to Claude Sonnet 5.6, the API's prefix check requires the system prompt, tools and earlier messages before them to be unchanged, and it also covers blocks written by Claude Sonnet 5.5 or Claude Haiku 5.5.

A running conversation that needs an edit, or already has one, has two routes. Finish it on your current model, or drop the failing blocks by sending the `thinking-binding-controls-2026-08-01` beta header with this setting until the conversation ends:

```json
"thinking": {
  "type": "adaptive",
  "block_binding": { "prefix_mismatch_behavior": "drop_block" }
}
```

Treat `"drop_block"` as a stopgap, because dropping blocks can raise output tokens.